Eligibility for Linked billing depends on the client type of the OAuth app used for signing in with Claude (beta). Only a confidential client can add it. That is the type for an app with a back end, a server that you run, which authenticates the app with a client secret or a signed JWT. A public client, which sends no credential, has no way to add Linked billing.